**Adapted trust weights in discover-brand**

The discover-brand skill in Tribe AI's Brand Voice plugin for Claude Cowork multiplies each item's score by a category trust weight. Under adaptive scoring, used only when no AUTHORITATIVE sources (official brand documentation) are found, those weights change as follows:

| Category | Default | Adapted |
|---|---|---|
| AUTHORITATIVE | 1.0 | 1.0 |
| OPERATIONAL | 0.8 | 0.9 |
| CONVERSATIONAL | 0.6 | 0.85 |
| CONTEXTUAL | 0.3 | 0.4 |
| STALE | 0.1 | 0.2 |

Four categories rise, and AUTHORITATIVE is unchanged.